**Questions and answers: Claude's role in a Launch stage startup**

*What is a founder trying to achieve at Launch?*
Anthropic's Founder's Playbook says the founder must build a repeatable, sustainable growth engine out of early traction. That involves readying the product for production, hardening the infrastructure under it and, simultaneously, building a real company around it.

*What does "repeatable growth" mean?*
One of the playbook's Launch exit criteria is growth that is repeatable and channel-driven. Retention alone does not satisfy it. Users must be acquired predictably through specific channels, and the unit economics must be understood, meaning the founder knows and can defend customer acquisition cost (CAC), lifetime value (LTV) and payback period.

*Which Claude tools does the guide expect founders to use?*
It expects all three forms to be in full use. Claude Code builds the product. Claude Cowork builds the company around the product. Claude helps operationalize this product and organizational knowledge. Output from any one of them becomes input for the other two, and the guide claims this is what makes an ultra-lean startup structurally possible.

*What does that handoff look like in practice?*
Technical debt supplies an example. The founder has Claude Code audit the codebase left over from the MVP (minimum viable product) stage and rank its structural weaknesses, test coverage gaps and refactoring candidates. That list goes to Claude, which is asked to triage and sequence the remediation.

*Does everything on that list get fixed at once?*
No. The sequencing distinguishes fixes needed before the next release, items that can wait a sprint or be handled alongside feature development, and debt that is acceptable to carry given the company's current stage.